`anthropic-efs-<RoleDigest>-maintenance`, with `RoleDigest` standing for your setup's 20-character value, works on three data prefixes in an Amazon S3 bucket for Enterprise Frontier Safeguards (beta) customer-owned storage: `slab/`, `media/` and `slab-manifest/`. There it reads objects, writes objects and adds delete markers. It lists those prefixes and `inventory/`, and it can list unfinished multipart uploads anywhere in the bucket. Its KMS key permissions are `kms:GenerateDataKey` and `kms:Decrypt`. Removing an object version is something it never does.